**Q: I'd love to start a mailing list for my Big Cartel shop, but a friend told me the email skill in the BigCartel Sales & CRO Skills - Automations.app plugin makes you install Poptin. True?**

Your friend is mistaken. In this Claude marketplace plugin, the `grow-big-cartel-email-signups` skill includes Poptin installation planning only when the merchant chooses it, and the listing calls the plugin's Poptin setup guidance optional. The skill's purpose is to grow an opted-in email list for a Big Cartel shop, one made of people who agreed to sign up. According to the listing, it covers optional inline or popup forms, launch alerts, consent and welcome drafts.